**Making a Python Claude Agent SDK agent answer in the executive style**

Suppose an agent's working directory contains `.claude/output-styles/executive.md`, a file defining an output style for executive readers, and the next session should use it. Two options are needed together. One turns on loading of project files from disk, and the other names the style inside a JSON string rather than a Python dictionary:

```python
client = ClaudeSDKClient(
    options=ClaudeAgentOptions(
        model="claude-opus-5-5",
        cwd="chief_of_staff_agent",
        settings='{"outputStyle": "executive"}',
        setting_sources=["project"],
    )
)
```

The loading option is `setting_sources`, and the one that picks the style is `settings`.